**Q: Someone linked me to "the Claude Haiku 4.5 system prompt." Which product is that prompt actually for, and is the link I should trust the one in the release notes?**

The system prompt Anthropic publishes for Claude Haiku 4.5 is the one the model uses on claude.ai and in the Claude apps. Its home is the system prompts release notes in the Claude Platform documentation, at the entry for this model:

https://platform.claude.com/docs/en/release-notes/system-prompts/overview#claude-haiku-4-5

So read it as a description of how Claude Haiku 4.5 is set up in those consumer surfaces, claude.ai and the apps. If what you wanted was the model's safety evaluations and deployment decisions, that is a different document, the system card, at https://www.anthropic.com/claude-haiku-4-5-system-card.